**Q: I'm always unsure which tasks are worth automating. When Brainlabs brought in Claude, did they have some rule of thumb for deciding, or did they just let people try things?**

They had a simple rule. Ben Vincent, CTO of the media agency Brainlabs, put it this way: "If you're doing something more than three times, you should try to automate it." CEO Dan Gilbert wanted that principle applied across the whole business, not just the engineering organization. Anthropic's case study on the Claude Cowork rollout lists the kinds of repeatable work that took up significant chunks of employees' days: drafting creative briefs, QA-ing media plans, pulling client reporting and summarizing campaign data.